General availability of the Chat tab and advanced file analysis in third-party (3P) Claude Desktop deployments did not turn either feature on: each still has to be opted into. The 2026-07-14 release, v1.21459.0, left availability as it was and removed the Beta label from the two keys involved, `chatTabEnabled` and `chatAdvancedFileAnalysisEnabled`.